**Q: I'm new to this. My chat history keeps getting longer, so won't a smaller and smaller share of my Claude prompt come from the cache as the conversation goes on?**

It doesn't have to shrink if you adjust the cache breakpoint as you go. A breakpoint is the `"cache_control": {"type": "ephemeral"}` marker used for prompt caching in the Claude API. The Claude Cookbook's multi-turn example (August 14, 2024, claude-sonnet-4-5) kept one on a system prompt of roughly 187,000 tokens and moved another to the newest user message on every turn. After the first turn, nearly 100% of input tokens were cached, and the script reported 100.0% on turns 2, 3 and 4. As a result, each next user message was read nearly instantly.